**Q: Rate limits are always counted per API key, aren't they?**

No. According to Anthropic's article "How to integrate APIs seamlessly," published October 27, 2025, each vendor implements rate limiting (a cap on how many requests you can send) in its own way. Some vendors count requests by user, others count by IP address, and some count by API key. Per-key counting is one of three methods the article lists, so it can't be assumed for a new vendor. Anthropic observes that teams typically learn these differences through months of debugging specific failure patterns rather than through upfront design.